**We loop over our organizations calling Security posture in the Compliance API, and some return 404. Those are free, right, since nothing came back?**

No. The Security posture endpoint is subject to both the shared Compliance API limit (600 requests per minute per parent organization) and its own lower limit, and a 404 is charged to both in these three situations:

- Security posture isn't available to the organization you requested.
- The Security posture page has been turned off for that organization.
- The endpoint doesn't serve that organization.

When you estimate the request rate of your loop, count those 404s the same way you count successful calls.